**What happens in Claude Desktop's Manual mode when the provider never returns a decision on a shell command? Is it blocked by default?**

By default it runs. In Claude Desktop 19.39161.1 or later, Claude tab sessions in Manual mode ask the inference provider, such as Amazon Bedrock Mantle, to review shell commands. When a command gets no verdict, your `builtinToolPolicy` setting determines the outcome:

- **Default policy:** the command runs. Claude can still refuse it if the request's content prevented the review, for example because the request was too long.
- **`Bash` set to `"ask"`:** Claude asks the user before running the command.

Getting no verdict differs from being flagged. A command that the review flags doesn't run, and Claude doesn't ask the user about it.